**Citations and HIPAA readiness**

On HIPAA readiness, citations have the status Eligible. Citations are the Claude API feature that returns the exact passages from supplied documents that support each claim in Claude's response. The endpoint to which this eligibility applies is `/v1/messages`, which belongs to the Messages API. HIPAA status is listed separately from zero data retention status, where citations are also eligible but restrictions apply to Covered Models.